**Q: Who is the person behind Respiro? I saw the name come up in something Anthropic published.**

Respiro's creator is Kostiantyn Vlasenko of Ukraine. Anthropic profiled him in a claude.com article dated May 1, 2026, titled "How a non-technical project manager built and shipped a stress management app with Claude Code in six weeks." The piece belongs to the "Day zero: founder stories" series, in which Anthropic profiles the builders behind startups. It introduces Vlasenko as a winner of the Claude Opus 4.6 Hackathon and lists Respiro, his iOS stress management app, as his startup.